`repo-reader` is the only worker in the Renewal Watcher template (anthropics/claude-for-legal) that touches untrusted documents. The template treats contract text, counterparty messages and CLM (contract lifecycle management system) comments as untrusted input and uses three-tier isolation. In that scheme `repo-reader` has only the `Read` and `Grep` tools. Its connectors are ironclad and gdrive, both read-only, with imanage off by default. What it returns is length-capped, schema-validated JSON.